**Avoiding stray "Default-N" sections**

A section named "Default-N" in a `pptxgenjs` deck has two causes identified by Anthropic's pptx skill. One is a slide that was given no section title. The other involves tables that auto-page onto continuation slides: if the script declared all of its sections at the start, those extra slides end up in the stray section. To prevent both, each section is declared immediately ahead of its first slide, using `pres.addSection({ title })`, and no `addSlide` call goes without `sectionTitle`.